A data analyst is co-writing a metrics proposal with Claude and wants to know where things will end up. Will every small fix produce a new copy of the text, and will lists of rough ideas clutter the draft itself?

The artifact management rules in Anthropic's doc-coauthoring skill, from the anthropics/skills GitHub repository, settle both questions. The artifact is the working draft that Claude and the user share. The skill tells Claude to use `create_file` for drafting full sections and `str_replace` for all edits, so a fix changes the existing text in place. Claude provides the artifact link after every change, which lets the analyst open the current version each time. Brainstorming is kept separate: artifacts are never used for brainstorming lists, because the skill treats those as just conversation. The analyst's rough idea lists therefore stay in the chat.